When an AI assistant needs to fetch experiments from GrowthBook or set up a new one, the relevant tools are `get_experiments` and `create_experiment`. Metrics and attributes have their own tools, named `get_metrics` and `get_attributes`. All four are among the tools provided by the GrowthBook MCP Server, available in the Claude marketplace as the Growthbook plugin.